The `performance-insights` skill in Anthropic's anthropics/commerce-agents repository sets an order for explaining a movement in a metric. The merchant agent first states what moved, by how much and against which baseline. It then confirms the movement, and if a partial period, a gap in the series or an unusual baseline explains it, the agent says so and stops. Otherwise it queries by segment, names the segment accounting for most of the movement with its share, and says whether a falling average is a lower level or a cheaper mix when the series show which.